`axt-verify` exit statuses `0` and `1` tell a scheduler how a check of the beta Access Transparency transparency log went. Status `0` means nothing failed. Not-logged events are only reported, as are pending events in `run`. Status `1` means a verification failure, to be treated as a security finding, not a transient error. Keep the state file and output, and report to your Anthropic account representative or Anthropic support. If every new event fails its inclusion proof, first rule out a release that does not rebuild your log's newest leaf version (the format version of its entries).